New hires at Fatima's analytics firm wait for someone to remember to put them in their team's Anthropic workspace. She maintains the Go onboarding service and wants it to add each person, then show who is in the workspace afterwards.

The Anthropic Go SDK covers this with two methods on `client.Organization.Workspaces.Members`, and both take the workspace ID as their string argument. `Add` accepts an `anthropic.OrganizationWorkspaceMemberAddParams` body, sends POST /v1/organizations/workspaces/{workspace_id}/members, and returns `*anthropic.WorkspaceMember`. `List` accepts an `anthropic.OrganizationWorkspaceMemberListParams` query, sends GET to that same path, and returns `*pagination.Page[anthropic.WorkspaceMember]`. Each also returns an `error`.

```go
var body anthropic.OrganizationWorkspaceMemberAddParams // populate before calling
member, err := client.Organization.Workspaces.Members.Add(ctx, workspaceID, body)
if err != nil {
	return err
}

members, err := client.Organization.Workspaces.Members.List(
	ctx, workspaceID, anthropic.OrganizationWorkspaceMemberListParams{})
```